**Q: I build the agenda for our conference, and my two headaches are guessing which talks will be popular and catching double-booked speakers. Can Claude help with either if we use RainFocus?**

Both are among the listed uses of the RainFocus connector for Claude. For popularity, Claude can check session attendance and interest data to spot demand patterns across sessions. For clashes, it can identify scheduling conflicts across speakers or across sessions. The connector also lets Claude query session schedules, speaker rosters, and room or session capacity, which is related information when you are weighing demand for a talk against the room it has been assigned.